**Does Anthropic's own legal department use Claude, or is this just something it recommends to customers?**

Anthropic's lawyers use it too. The company's deployment guide for the legal industry, introduced in the May 15, 2026 article "Deploying Claude across the legal industry," describes how Anthropic's own legal team uses Claude to accelerate its most tedious processes. Two examples are named: contract redlining and marketing content reviews. Contract review and redlining also appears on Anthropic's list of tasks for which legal teams across the industry were running Claude, so the in-house example overlaps with what Anthropic reported seeing elsewhere.